Administrators can test their control over user-installed servers with five questions. Is there a list of approved servers, with the criteria for acceptance published? Are client configurations on managed machines inventoried all the time? Has a default way of isolating local servers been written down? Is activity on those machines kept in audit logs? Can one server's outbound traffic be blocked and its credentials rotated everywhere? Five yes answers complete the fleet checklist for local Model Context Protocol (MCP) server security.